**Q: A coworker described MCP as "transport agnostic." That sounds like jargon to me. What does it actually mean for my project?**

It means that the two ends of a Model Context Protocol (MCP) connection aren't tied to a single way of talking. The MCP client (the piece in your application server that reaches out for tools) and the MCP server (the piece that provides those tools) can communicate using different methods.

For example, a client can talk to a GitHub MCP server running locally through standard input/output, or it can talk to an MCP server for GitHub over WebSockets. HTTP and various other network protocols are options as well. This flexibility in communication method is one of MCP's key strengths.